A freelance translator, Émile, is leaving for a holiday and asks Claude to set an out-of-office message on his Live address and to find a slot when two clients are both available. Neither request works, although Claude searches his mail without trouble.

The reason is his account type. A personal Microsoft account, connected through the Microsoft 365 connector on a Free, Pro, Max, or Ultra plan, covers Outlook and OneDrive with some features missing. It doesn't include SharePoint, Teams, meeting transcripts, mail filters, automatic replies, shared mailboxes or calendars, or finding times when other people are free. Both of Émile's requests are on that list, so he has to do them outside Claude. With the personal account Claude can still search his email and calendar, draft and send messages, manage calendar events, and send invitations.